After pairing his company's Slack with Claude, Tomás gets a message from the finance team: their channel isn't getting answers from `@Claude`, while every other channel works. He suspects a few places were left on the old version but doesn't want to test each one by hand.

The Claude Tag admin settings list them for him. Under **Claude's access > Channels**, any workspace or channel still set to Legacy (the earlier, per-user Claude in Slack) shows **legacy Claude in Slack** in the **Changes from defaults** column. Tomás opens each marked row, goes to its **Advanced** tab and sets **Claude Tag version** to **New**. Pairing defaults everything to **New**, so the list is usually short. The **Slack** row never carries this marker and needs its own check.